**Would a 32-character random string do as the `code_verifier` for Claude Platform OAuth? And how do I turn it into the challenge in Python?**

Thirty-two is too short. Claude Platform OAuth (beta) needs a `code_verifier` of 43 to 128 characters. The `code_challenge` in the pushed authorization request (PAR) is `BASE64URL(SHA256(code_verifier))` without padding. With Python's standard library:

```python
import base64, hashlib, secrets

code_verifier = secrets.token_urlsafe(64)  # 86 characters
digest = hashlib.sha256(code_verifier.encode()).digest()
code_challenge = base64.urlsafe_b64encode(digest).rstrip(b"=").decode()
state = secrets.token_urlsafe(32)
```

Two other PAR parameters have a ceiling of 2,048 characters each. `state` must be random and single-use, and you check it on the callback. `redirect_uri` must exactly match a redirect URI registered on your app.